**Is there a log on Anthropic's side for federated logins? All my client shows is `authentication_error`, and I can't tell which part of our Idira Secure Workload Access setup is wrong.**

There is. Open the **Authentication events** tab in the Claude Console. It lists your workload's Workload Identity Federation token exchanges, where the workload trades its JWT-SVID (the short-lived JWT that Secure Workload Access issues) for an Anthropic access token. When an exchange fails with a `401` `authentication_error`, the tab shows the reason, such as `jwt_issuer_mismatch`, `jwt_kid_not_in_jwks`, `match_subject_prefix` or `jwt_lifetime_too_long`. Each reason has its own fix, so read it before you change any settings. The tab is at `https://platform.claude.com/keys/workload-identity?tab=history`.